Someone hunting for an artifact they built in Claude Cowork before August 19, 2026 should start in the sidebar and select "Artifacts." If the list is long, the "Filter by" dropdown at the top right trims it down. The items to look for carry a "Cowork" label, which identifies them as live artifacts. Users of the new Claude experience that merges chat and Cowork may see a somewhat different interface.